A user who asks Claude to "abstract this chart" or "pull structured data from these notes" is making a request that one skill in Anthropic's healthcare plugin was written for. The same applies to "what does this note say about [field]" and "extract [variables] from this note", and to anyone assembling a cohort, registry or chart-abstraction dataset out of unstructured clinical text. These are the stated triggers of clinical-note-extract, found in the anthropics/healthcare GitHub repository.